**Why one policy can behave differently on two SSH hosts**

An administrator may set a single Claude Desktop policy and see it applied differently on two remote machines. The reason is where the work happens: in an SSH remote session, Claude Code executes on the host, whose OS, packages, and configuration all matter. The bulk of the local Code session policy still applies there, though not all of it. What overrides it is the host's own Claude Code managed settings. If they exist, they take precedence over the policy from Claude Desktop, which matches how local sessions behave.